A `thinking_mismatch_allowed` entry identifies a thinking block that failed the prefix check yet reached the model unchanged, because the Claude API did not enforce the check on that request. The entry type was added to `input_transformations` on September 14, 2026, under the `thinking-binding-controls-2026-08-01` beta header. Logging these entries reveals edits to `system`, `tools`, or earlier messages, which is useful before you enforce the check with `prefix_mismatch_behavior`.